**The worker that builds the deck in Anthropic's Pitch Agent template must need CapIQ and Daloopa access to fill in the numbers, doesn't it?**

No, it has no connectors at all. In the Pitch Agent managed-agent template in anthropics/financial-services, the leaf worker called `deck-writer` has three tools, `Read`, `Write` and `Edit`, and its connector entry is "None".

`deck-writer` is the template's Write-holder, the one worker of the three that holds `Write`. Read-only access to CapIQ and Daloopa goes to the other two, `researcher` and `modeler`. As a result, the worker with `Write` has no link to the data connectors, and the workers with those connectors lack `Write`.